**One Claude usage limit across product surfaces**

Claude's usage limit is shared across its product surfaces. Activity on claude.ai, in Claude Code and in Claude Desktop all counts toward the same limit, which controls how much you can interact with Claude over a period of time. None of the three has a separate allowance, so messages sent on claude.ai reduce what remains for work in Claude Code or Claude Desktop.